**Can the Claude Code self-hosted runner start my own script for each session?**

*I want some setup to happen whenever a cloud session launches on our hosts. Can I put a script in front of it?*

Yes, with `--exec-path <path>`. The runner is the process that executes Claude Code cloud sessions on your own hosts in a self-hosted environment (public beta on Team and Enterprise plans). For each session it spawns an executable, and by default that executable is the runner's own binary. Point `--exec-path` at a different binary or a wrapper script, and the runner spawns that for every session instead.

```bash
claude self-hosted-runner \
  --environment-secret-file /etc/claude/secret \
  --exec-path /opt/claude/session-wrapper.sh
```

The equivalent environment variable is `SELF_HOSTED_RUNNER_EXEC_PATH`. If you set both, the flag takes precedence.